`Content-Type: application/json` and `anthropic-version: 2026-10-21` are the two headers shared by the Create External Key curl examples for Claude Platform on AWS and for Google Cloud (Anthropic managed). Create External Key is the beta Claude API endpoint `POST /v1/organizations/external_keys`. The first header declares the request body as JSON. The second, which the endpoint defines as an optional string, carries the version value `2026-10-21`.

```bash
-H 'Content-Type: application/json' \
-H 'anthropic-version: 2026-10-21'
```